Consider two Claude Tag domain entries, one matching any port and the other naming so many ports that the Activity Feed cuts the list. Their rule events, `ccr_agent_proxy_rule_created` or `ccr_agent_proxy_rule_updated`, look different. The first entry's event has an empty `ports` field. The second entry's event has a partial list in `ports` and sets `ports_truncated` to `true`. Rule events omit details of a change when the organization uses a customer-managed encryption key or couldn't be checked for one. Use of the Claude Tag API, which is in beta, is confined to Claude Enterprise organizations.